Outside a Kubernetes pod, the setup component for MCP tunnels on Claude Platform (research preview) has no fallback location for its results, so you must specify one. Inside a pod it detects the environment and falls back to `k8s-secret:mcp-tunnel`, though a Helm install uses `k8s-secret:<release>` because the chart passes that value. A destination is written as `k8s-secret:NAME` for a Kubernetes secret or `dir:/path` for a directory. The flag carrying it is `--output`, shared by `setup init` and `setup renew-cert`.